**Division of labor in the estate-and-tax-brief skill**

The estate-and-tax-brief skill, part of Anthropic's Claude for Financial Advisors plugin, checks whether a household's accounts match its estate plan. It splits data gathering between Claude and a set of `claude-for-financial-advisors:source-extract` subagents, and it keeps the subagents' job narrow.

A subagent fills in a schema block for one system and stops there. It is instructed not to interpret, match or flag anything. Step 5 of the skill compares two sides and needs both as raw normalized lists, and a subagent that drew conclusions early would pre-empt that comparison with a read that Claude cannot audit.

Identity also stays out of the subagent's hands. When a read returns `IDENTITY MISMATCH`, it brings back candidates, Claude shows them to the advisor, and that single read goes out again only after the advisor says which household is correct. No other return warrants a re-dispatch.

Completion is Claude's responsibility. If a dispatch errors, is refused because the concurrent-subagent limit is reached, returns `CANNOT CALL`, or is still out when the turn would otherwise end, Claude performs that read inline with the same system, tools, schema and window. The skill states the principle this way: "a slower brief is the fallback, a half-built one never is." An `IDENTITY MISMATCH` does not count as an outstanding read, and neither does a read still waiting for the advisor to name the book of record (the system to treat as authoritative for the household), since that read has not been dispatched.

An inline read obeys the same provider instructions as a dispatched one. Before its first call, Claude lists `${CLAUDE_PLUGIN_ROOT}/providers/`; where a folder carries that system's name, Claude reads every file inside and follows it throughout the read.